**Clear and specific instructions for Claude**

Clear and specific instructions are what Claude, Anthropic's AI model, works best with. A prompt is the message a person writes to Claude, and when that message isn't producing a helpful answer, its instructions can be revised to be clearer and more specific. For example, "Write something about my garden" can become "Write a three-paragraph description of my vegetable garden for a neighborhood newsletter."